**I reran my cleanup job and the second pass threw 404s on every install-setting delete. I expected repeat deletes to succeed quietly. Is something broken?**

Nothing is broken. The Plugins API for Claude Enterprise returns `404` when `DELETE /v1/organizations/plugins/{plugin_id}/installation_settings/{target}` names a target that holds no setting of its own. Your first pass removed the settings, so the second found nothing to remove.

The `organization` target follows the same rule. A plugin that already inherits its marketplace's default has no organization-wide setting of its own, so deleting that target returns `404` too. If the job must be rerunnable, list the plugin's installation settings first and delete only the targets that appear. Member-owned plugins also return `404` on these endpoints, since installation settings exist only on organization-owned plugins.